A legal technologist is writing an internal guide on looking up patent litigation records from Claude. She wants the exact names of the search and lookup tools so that colleagues recognize them.

The Ex Parte connector, for Ex Parte Enterprise accounts with MCP enabled, includes these tools:

```
find
get_case
get_patent
get_party
get_attorney
get_firm
get_judge
get_reexam
get_reexam_statistics
get_ptab_institution_statistics
```

The names line up with what the connector is described as doing: finding U.S. patent-litigation cases, patents and reexaminations, and exploring parties, attorneys, law firms and judges. Besides `find`, seven of them are named for a kind of record, from `get_case` to `get_reexam`. The remaining two, `get_reexam_statistics` and `get_ptab_institution_statistics`, are named for statistics. Her guide should add that record permissions and document availability apply.